`{domain}.{action}` is the naming convention for persisted event type strings in Claude Managed Agents (beta). In `user.message`, `agent.tool_use` and `session.status_idle`, the part before the dot gives the domain and the part after it gives the action. Event deltas, which are stream-only, are the exception to this pattern. Webhook event types form a separate list, and some of them are spelled differently: the webhook name `session.status_idled` corresponds to the stream's `session.status_idle`.